A Claude Enterprise organization can call the Plugins API's Validate Plugin Marketplace Archive endpoint (`POST /v1/organizations/plugin_marketplaces/validate_archive`) without any beta header, on one condition: the request then has to include the `anthropic-version` header, for example `anthropic-version: 2026-10-21`. The optional beta header, which the endpoint accepts when a client does send it, is `anthropic-beta: ce-plugins-2026-09-01`.